An airline loyalty program is split across three teams: the points ledger is in C#, the partner feed in Go, and the upgrade engine in Java. An architect wants one guideline for how each team describes its functions' arguments to Claude, and assumes a shared JSON file will do.

Each SDK offers the tool runner, a beta feature that runs tools when Claude calls them, but the input schema (the JSON description of a tool's parameters) comes from a different place in each language:

- **C#:** the developer writes it by hand in the `InputSchema` of the `BetaTool` that serves as the `Definition` of a `BetaRunnableTool`.
- **Go:** `toolrunner.NewBetaToolFromJSONSchema` reflects on the handler's input struct and generates the schema from its `jsonschema:` tags.
- **Java:** the SDK derives it from an input class annotated with `@JsonClassDescription` and `@JsonPropertyDescription`.

The guideline needs three short entries, and only the C# one involves writing the schema by hand.